Hearing from a subagent before its turn is over is possible in a Claude Managed Agents (beta) session with async tools, but only through a message it sends early; its final reply stays held until the turn ends. A subagent can also go quiet, reading what a script produced and then waiting with no answer to the primary thread. For that case the server has a single reminder to reply, at the cost of one more model request.